**Q: EKS, `cma-sandboxes` chart, second Claude Managed Agents environment. What's the install command?**

Reuse the first release's settings file, point Helm at the new namespace, and switch off RuntimeClass creation on the command line:

```sh
helm install cma-second oci://us-docker.pkg.dev/anthropic-public-registry/sandboxes/charts/cma-sandboxes --version <version> --namespace cma-second -f cma-values.yaml --set runtimeClass.create=false --wait
```

The RuntimeClass is the cluster-wide object that the gVisor sandboxes run under. On EKS the first release keeps creating it, so the shared `cma-values.yaml` must not contain `runtimeClass.create` at all. Every release after the first needs `--set runtimeClass.create=false` on its `helm install` and again on every `helm upgrade` of that release. Before installing, create the `cma-second` namespace with the same labels as the first one, plus its own Secret and certificate.